An app that suggests interior paint colors gave one customer an odd palette at about 3 p.m., and the developer hopes that Claude Platform on AWS kept the wording of the exchange somewhere in its dashboard.

The Claude Console's **Logs** page can help find the request, but it won't show the text. Its entries hold per-request metadata such as time, model, workspace, token counts, and status. Prompts and responses are not included, so the wording has to come from whatever the paint app itself recorded. What **Logs** can tell her is which model and workspace handled requests around that time and what status they had.

Opening the page takes the Admin role, selected when signing in from the AWS Console. **Logs** doesn't go through the AWS gateway; its requests reach Anthropic directly and bypass IAM action checks.